**Why an authorization code exchange is refused**

Sending the wrong `redirect_uri` or `code_verifier` with an authorization code in the Claude Platform OAuth beta costs you the code, because a mismatch consumes it. The exchange is also refused for a code that is expired or spent, after the approving person signs out, or when a customer whose connection holds a refresh token approves the same scopes a second time. The token endpoint names all of these failures `invalid_grant`, a value that can appear on refresh requests as well.